The setup token serves installation work on a Claude Enterprise MCP tunnel. With it, the setup component of the tunnel stack can add, view, and revoke that tunnel's certificate authorities (CAs). Its lifetime is either 1 day or 7 days, and an Owner revokes it after setup. Revoking it is safe for a running install, which doesn't need the token. A deployment that supplies its own certificates never needs one.